**What's the fastest smoke test after setting up credentials for `ant`? Two commands, tops.**

List the models, then send one message. Both run straight from the shell with the Anthropic CLI:

```sh
ant models list
ant messages create --model claude-opus-5-6 --max-tokens 1024 --message '{role: user, content: "Hello"}'
```

The first command lists models. At a terminal without `--format` it opens the interactive `explore` view, so add `--format json` if you want printed output. The second sends a user message to the model `claude-opus-5-6` with `--max-tokens` set to 1024. The `--message` value uses relaxed YAML with unquoted keys, and strict JSON is accepted there too.